An architect designing a build-failure triage bot writes in her design notes that, since the agent's commands run on company hardware, Anthropic will keep nothing from the runs. She wants to confirm that sentence before the design is circulated.

The sentence needs correcting. The arrangement she has in mind is zero data retention (ZDR), and Claude Managed Agents is not eligible for it. There is one exception: self-hosted Managed Agents under Legacy ZDR. Running self-hosted workers, the beta processes that claim sessions and execute their tool calls on your own hosts, falls within that exception only under Legacy ZDR. Self-hosting alone doesn't make the bot eligible.

A Managed Agents session is a stateful resource, and its transcript persists until you delete it. Her notes should say that ZDR doesn't apply unless the deployment is self-hosted under Legacy ZDR, and that triage transcripts remain until the team deletes them.